A refresh's `email` claim holds the current address on the person's Claude account, provided that the refresh's scopes include `email`. In signing in with Claude (beta), that ID token never has `email_verified`, and the gap reveals nothing about verification. The app therefore relies on what it recorded at the person's sign-in: the address, and whether `email_verified` was in the ID token. If the refreshed address equals the recorded one, handle it as at sign-in. If it differs, regard the new address as unverified.